**Waiting until a proxy Deployment change has rolled out**

After you edit the Deployment, old pods can keep answering requests until the rollout completes, so you need a way to wait for that point. For the self-hosted Agent Proxy in Claude Code, the tool is the `rollout status` subcommand of `kubectl`, given your own context, namespace, and Deployment name:

```bash
kubectl --context '<context>' -n agent-proxy rollout status deployment/agent-proxy
```

The shell you use must have access to the cluster. A success message is the cue to list the pods next.